Gumloop agents can run in the cloud, and the platform's Claude Marketplace listing gives two ways for a run to start: on a schedule, or when something happens in a user's apps. The listing files this capability under the heading "Always on and proactive." It adds that users of the AI agent platform can bring their agents into team chats and channels.